A maintenance planner answering the cost questions during setup figures he'll save a step and pastes in the login key for one of the plant's systems right after the burden rate. The Claude for Manufacturing plugin's `onboarding` skill doesn't accept credentials this way. Although the commercial rates group of the interview does capture sensitive values such as labor rate, burden rate, margin rules and downtime cost per hour, that handling doesn't extend to secrets that grant access. If someone pastes a token, password or API key in the middle of this group, Claude refuses it and never repeats it. The rule follows the plugin's `shared/secret-config.md`, the same file that sets the storage rule for the rates themselves.